**Refreshing integration status after adding a connector**

Once a previously missing connector has been set up, this command checks the integrations again:

```
/corporate-legal:cold-start-interview --check-integrations
```

Each integration is shown with one of three marks. A tested, working connection gets ✓. One that is configured but could not be verified gets ⚪, along with a single line on confirming it in MCP settings. One that is not found gets ✗, together with the manual fallback and connection steps. This reporting format is defined by the cold-start-interview skill of the corporate-legal plugin in Anthropic's anthropics/claude-for-legal repository.